**How to refresh mock responses after adopting Claude API version `2026-10-21`**

Unit tests often replay hand-written fixtures, which are stand-ins for real API responses. Fixtures that keep retired field names let broken code pass. These steps bring Python fixtures for the Admin API and the Claude Enterprise Analytics API in line with version `2026-10-21`. The values shown are placeholders, and each fixture lists only the field under test.

1. **Group members.** Rename `group_id` to `rbac_group_id` in fixtures for RBAC (role-based access control) group members, including the one that mimics the response to removing a member.
2. **Rate limits.** Replace `group_type` with `group.type` in organization entries, workspace entries, and the response to setting a workspace's rate limits.
3. **API keys.** Remove `workspace_id` and write three fixtures around `scope.workspace_id`: a key in an ordinary workspace, a key in the default workspace, and an organization-scoped key. The first two hold a workspace ID. The third omits the field.
4. **Per-user reports.** Change `actor.email` to `actor.email_address` in both the usage and the cost fixtures.
5. **Activity summaries.** Replace `summaries` with `data`.

```python
member = {"rbac_group_id": "<group id>"}
rate_limit = {"group": {"type": "<group type>"}}
workspace_key = {"scope": {"workspace_id": "<workspace id>"}}
default_workspace_key = {"scope": {"workspace_id": "<default workspace id>"}}
organization_key = {"scope": {}}
report_actor = {"actor": {"email_address": "<address>"}}
activity_summaries = {"data": []}
```

Run the suite after deleting the old names outright. Each resulting lookup failure marks code that still expects a field which version `2026-10-21` stopped returning.